Which tools did the Claude API fetch from each MCP server, and how do you hold that list fixed for a later request? A beta released on September 22, 2026 answered both questions with a single block. With the `mcp-client-2026-09-15` and `inline-tools-2026-09-15` headers both set, the response records each server's fetched list, and returning the record pins it. The block type is `mcp_tool_listing`.